An online shop is building a support agent that reads a customer's ticket, looks up the order, consults the help center and drafts a reply. The developer wonders whether the order system's address has to be opened to the agent along with the help center.

It does not, provided the shop's own application runs the order lookup. A lookup run that way needs no host in the list. In Claude Managed Agents (beta), a cloud environment with `limited` networking lists permitted hosts in `allowed_hosts`, and this agent needs one: the help center, which it reads with the `web_fetch` tool. In Python:

```python
environment = client.beta.environments.create(
    name="support-agent",
    config={
        "type": "cloud",
        "networking": {
            "type": "limited",
            "allowed_hosts": ["help.example.com"],
        },
    },
)
```

The shop replaces `help.example.com` with its real help center host and leaves the order system off the list.